**Could an old `ANTHROPIC_API_KEY` in CI leak into my Google Cloud calls?**

*Our pipeline exports `ANTHROPIC_API_KEY`, `ANTHROPIC_AUTH_TOKEN`, and `ANTHROPIC_BASE_URL` for other jobs. I'm adding a step that uses the SDK for Claude Models on Google Cloud (Anthropic managed).*

The SDK client for this offering ignores all three variables, so they change neither its authentication nor its destination. To override its base URL, use `ANTHROPIC_GOOGLE_CLOUD_BASE_URL`.

The `ant` CLI matches the SDK only on the URL: it doesn't send requests for this offering to `--base-url` or `ANTHROPIC_BASE_URL`, and its own flag is `--google-cloud-base-url`. Credentials are different. If an API key or authentication token is set, `ant` can use it instead of your Google Cloud settings, so clear those in any step that runs the CLI.